Prospects keep telling an account executive either that a rival looks similar or that they would rather change nothing. He wants one place that says what the company offers and how it differs. In guidelines built on the template of the Brand Voice plugin, a Tribe AI plugin for Claude Cowork, that place is the Messaging Framework, which has three parts. The Primary Value Proposition is a one-sentence core value statement, followed by the variations observed, each with its source document. Key Message Pillars list the main ideas the brand returns to. Competitive Positioning covers both of his problems:

```
- vs. [Competitor A]: [how we differentiate]
- vs. [Competitor B]: [how we differentiate]
- vs. Status Quo: [why change is worth it]
```

The named competitor lines address the rival, and the status quo line addresses the prospect who prefers to stay put.